**Q: I do purely transactional work. My understanding is that the legal-builder-hub recommender takes that into account and isn't only matching keywords. Is that right?**

That's right. The related-skills-surfacer skill in the legal-builder-hub plugin, part of Anthropic's claude-for-legal repository, starts from a description of the task you were just doing and compares it with registry skills on three criteria. One is keyword overlap between the task and the skill descriptions. Another is fit with your practice profile, and the skill's own example is your case: "don't suggest litigation skills to a transactional lawyer." The third is that the skill is not already installed. Filtering by profile is the default notification setting, while the "All" setting surfaces any match.